Tom is three weeks into his first recruiting job at a logistics firm. He found one warehouse planner online and messaged her yesterday, and he has a short video call booked with another. He is unsure how to label each person and what he should be doing for them. The first two stages in the `recruiting-pipeline` skill, part of Anthropic's HR plugin in anthropics/knowledge-work-plugins, settle both cases. Sourced means that a candidate has been identified and reached out to, and its key action is personalized outreach. Screen is a phone or video screen, and its key action is evaluating basic fit. The planner he messaged therefore belongs in Sourced. The video call is the other candidate's Screen, and Tom's task on that call is to judge basic fit, since structured evaluation is the key action of the later Interview stage.